# The environment key, from the Console to the code that uses it

A worker for a self-hosted Claude Managed Agents environment runs the agent's tools on your infrastructure, and it identifies itself with an environment key. This page tracks that one credential through three stops.

**Stop 1: the Console.** Once the environment has been created, open its page in the Console and generate the key there. It resembles `sk-ant-oat01-...`. Set it as `ANTHROPIC_ENVIRONMENT_KEY` before starting a worker.

**Stop 2: an always-on Python worker.** The script reads the key, along with the ID in `ANTHROPIC_ENVIRONMENT_ID`, and hands the key to two objects. This excerpt belongs inside an async function:

```python
environment_key = os.environ["ANTHROPIC_ENVIRONMENT_KEY"]
environment_id = os.environ["ANTHROPIC_ENVIRONMENT_ID"]
async with AsyncAnthropic(auth_token=environment_key) as client:
    worker = EnvironmentWorker(
        client,
        environment_id=environment_id,
        environment_key=environment_key,
        workdir="/workspace",
    )
    task = asyncio.create_task(worker.run())
```

The async client gets it as `auth_token`, and the worker gets it as `environment_key`. A full script goes on to await `task` within the `async with` block.

**Stop 3: `handle_item()`.** This `EnvironmentWorker` method services one work item that is already claimed. Called without a key, it looks at the worker's own `environment_key` first and at `ANTHROPIC_ENVIRONMENT_KEY` second.

**A different credential.** The per-session secret is separate from the environment key and has a fallback of its own, `ANTHROPIC_WORK_SECRET`. The IDs default to `ANTHROPIC_WORK_ID`, `ANTHROPIC_ENVIRONMENT_ID` and `ANTHROPIC_SESSION_ID`.

Taken together, these defaults explain why `handle_item()` needs no arguments in a container started by `ant beta:worker poll --on-work`. The method also deals with non-session work items by itself, ignoring and force-stopping them.